Equipment tracking at a community rowing club falls to Henrik, who keeps boats, oars and repair dates in a Superhuman Docs table. This season he needs a new column, some fresh rows and a different view, and he wants to know how finely Claude can work with tables.

The Superhuman Docs plugin in the Claude marketplace provides ten table tools, which are named operations offered to Claude. They fall into four groups:

- Whole tables: `table_create` and `table_delete`
- Columns: `table_columns_read`, `table_columns_manage` and `table_columns_delete`
- Rows: `table_rows_read`, `table_rows_manage` and `table_rows_delete`
- Views: `table_view_manage` and `table_view_delete`

Columns and rows each have a read, a manage and a delete tool, while views have a manage and a delete tool. Henrik's three jobs concern columns, rows and views, and each of those has its own group in the list.